`MEETING_FAIL_PASSWORD_ERR` is meeting error code 4 in the Zoom Meeting SDK for Windows. The Zoom plugin's troubleshooting guide reads it as a wrong meeting password and says to verify the password. Two other codes in the same table share a single solution with each other. `MEETING_FAIL_SESSION_ERR`, code 5, signals an invalid meeting session, and `MEETING_FAIL_MEETING_NOT_EXIST`, code 8, signals an invalid meeting number. For both of these, the guide's fix is to verify the meeting number.